**Q: Memory toolset `configs` entries on `anthropic_beta_bedrock_agent` have both `name` and `type`. I assume `name` is a label I pick and `type` is the required field that chooses the tool?**

A: No, `name` is the required attribute that chooses the memory tool. In the Anthropic Terraform provider's resource for a Managed Agents agent on Amazon Bedrock, the `type` string in a `tools.memory_toolset_20261030.configs` entry is optional, and if you set it, it must equal that entry's `name`. Both take the same seven values: "memory_list", "memory_read", "memory_search", "memory_write", "memory_str_replace", "memory_append" and "memory_delete".

```terraform
configs = [
  { name = "memory_read" },
  { name = "memory_str_replace", type = "memory_str_replace" },
]
```

The first entry omits `type`, and the second repeats the name in it.